One Kubernetes cluster at a wedding-planning marketplace hosts a vendor-matching service and a speech-drafting helper in different namespaces. The platform engineer wants each to call the Claude API under its own identity and fears having to register the cluster twice.

A single registration is enough. In Workload Identity Federation, the cluster is registered as a federation issuer, and a federation rule (`fdrl_...`) binds that issuer to a service account, a non-human identity in the Anthropic organization. A rule reads: "when a JWT from issuer X has claims that look like Y, mint a token for service account Z with scope S."

An issuer can have many rules, for example one for each team, namespace, or permission level. The engineer writes two rules on the same issuer, each matching one namespace's JWT claims and targeting that service's own service account.